**Q: If I switch to a streaming HTTP client for Claude Managed Agents events, does it replace the client for my whole PHP app? I'd rather not touch the other SDK calls.**

It doesn't replace anything globally. In the Anthropic PHP SDK, the transporter (the HTTP client that carries a request) is chosen per request through `requestOptions`. You build one Guzzle client in stream mode and hand it only to `streamStream()`:

```php
$streamingClient = new GuzzleHttp\Client(['stream' => true]);

$stream = $client->beta->sessions->events->streamStream(
    $session->id,
    requestOptions: ['transporter' => $streamingClient],
);
```

Everything else, including `$client->beta->sessions->events->send()`, goes on using the default client with no extra arguments. Leave the option off `streamStream()`, though, and the default buffered client will never return from the open-ended session stream.